Keeping your original prompt and reusing it is a way to get variance commentary from Claude again after the next close. The message that first set out the audience, the sources to cite, and how to mark gaps serves as the repeatable request. This is the substitute to use when you can't save the request as a skill because Claude's skills are off for you.